The release checklist for a ferry timetable assistant has a branch that asks "Where is our encryption key stored?" and picks the setup steps from the answer. That branch tests the wrong thing. With the Anthropic Terraform provider, the way a key gets attached to a workspace follows the platform that the provider block uses. There are three cases: the Claude API, Claude Platform on AWS, and Claude Models on Google Cloud (Anthropic managed). The key's location plays no part in choosing among them.

The checklist should therefore ask which platform the provider block targets. Two lines belong above the branch, because they hold in all three cases. Grant Anthropic access to the key before attaching it. Also confirm that it's the right key, since a key attached to a workspace can't be detached or replaced afterward.